The Claude Mythos family has two entries on Amazon Bedrock's `bedrock-mantle` endpoint. Claude Mythos 5.1 uses the ID `anthropic.claude-mythos-5-1`, and Claude Mythos 5 uses `anthropic.claude-mythos-5`. Their access status reads "Active (verification required)", and both are limited-availability models, unlike the models marked open to all Amazon Bedrock customers. A further version, Claude Mythos 5.2, isn't on `bedrock-mantle` at all, since Amazon Bedrock provides it solely through `bedrock-runtime`.